`competing_candidates` is a required list of strings in the supplier-caused flag, the contract that carries a vendor-defect determination from `root-cause-capa` to `supplier-quote-request` in the claude-for-manufacturing plugin. It lists the other candidate causes and their standing. A determination that led among three near-equals is a different claim from one that was clearly ahead, and the buyer opening a sourcing action deserves to know which it is.

```yaml
competing_candidates:
  - "Operator print revision, ranked third. No evidence of uncontrolled prints in circulation."
```